**Session ID and thread ID on Claude tool spans: when are they set?**

Claude's OpenTelemetry tool spans (`anthropic.tool_use`, `anthropic.mcp_tool_use`, `anthropic.custom_tool_use`) have two such attributes, each with its own rule.

`anthropic.session.id` holds the ID of the Managed Agents session. A tool use outside such a session has no session, so the attribute is missing on the Messages API and in the Anthropic SDK's Messages tool runner.

`anthropic.session.thread.id` is narrower. It holds the session thread ID and appears only on the SDK spans of the session tool runner. Even there, it is absent when the tool use happens on the primary thread.